Enterpret is a listing in the Claude marketplace that connects the Enterpret product to Claude. Once the connection is made, users can analyze customer feedback and voice of customer data from within Claude. The listing carries the tagline "Get answers from unified feedback of your customers."